**Claude Free, Pro and Max: which training terms apply**

Claude Free, Pro and Max are Anthropic's consumer products, and their model-training terms are documented separately from those for commercial products. The consumer terms also cover Claude Code when it is used from an account on one of those three plans. Statements about how Anthropic handles training data for commercial products, such as Claude for Work and the Anthropic API, come from a different Privacy Center article and should not be assumed to describe Free, Pro or Max accounts.